Some use of location can be switched off on Claude Free, Pro and Max, and some cannot. The part a user controls serves features like web search, and Anthropic calls it optional collection for product features. The part that always stays on supports terms compliance, abuse prevention and regional feature availability, and Anthropic calls it mandatory collection for platform security and anti-abuse. Both descriptions concern Anthropic's consumer products.